**I keep wondering why the insurer Curative turned to an AI agent for signing up doctors instead of just hiring more staff. How big was the difference in volume?**

The starting pace was far too slow for a national provider network. Curative signed 2,100 provider contracts in all of 2025, and CEO Fred Turner said that "at 2,000 a year, we realized it would still be a 30-year build." Anthropic's November 10, 2026 article on the company says hiring alone couldn't close a gap that size.

Curative's answer was Gwen, a contracting agent built on Claude. As of that article, the company had signed 23,000 provider contracts with Gwen and was adding 2,000 to 2,400 new contracts a week, roughly its whole 2025 total every week.